The all-50-task view of Anthropic's DeepResearch Bench II results (November 3, 2026) scores every refused or stopped research attempt as 0. Under that rule Claude Sonnet 5.5 at `high` effort earned 56.8% and Claude Opus 5.5 at `medium` earned 54.6%. Claude Fable 5.1 earned 54.7% at `low`, 56.6% at `medium`, and 57.0% at `high`. Against Sonnet 5.5, Opus 5.5 differed by -2.2 points (95% interval -7.6 to 3.2) and Fable 5.1 at `high` by 0.2 (-5.5 to 5.9). Both intervals contain zero, so the larger models' lead on the 44 fully graded tasks disappears.